**I assumed the nftables egress rule for Claude Code self-hosted runners locks down every account on the VM. Does it?**

No. In the example rule for runners on a Linux VM behind the self-hosted Agent Proxy (public beta), the `output` chain sorts traffic by user:

```text
meta skuid "claude" jump runner
meta skuid != "claude" accept
```

Traffic from the `claude` user jumps to the `runner` chain, and other users' traffic is accepted. The `runner` chain drops non-local source addresses, then rejects DNS on TCP and UDP port 53 and SSH on loopback port 22. It accepts other loopback traffic and includes an optional line for monitoring replies from the health port. Outbound, it allows `<proxy-ip>` on TCP port 8443 and addresses in the `direct_api` set on TCP port 443. A final `reject` refuses everything else.